**From a logged ID to the trace page**

Each row in a translation agency's job log holds only a session identifier. When a subtitle job comes out oddly, the developer wants to jump from that row straight to the run's trace.

A Claude Managed Agents session has a trace URL that is assembled from its session ID. In Python, after `client.beta.sessions.create` returns:

```python
workspace = "default"  # use the workspace ID if the API key is not in the Default workspace
print(f"Trace: https://platform.claude.com/workspaces/{workspace}/agents/sessions/{session.id}")
```

For a key in the Default workspace, this yields `https://platform.claude.com/workspaces/default/agents/sessions/` followed by the session ID. The `default` segment is correct only for such keys. If the agency's API key belongs to another workspace, that workspace's ID takes the place of `default`, which is why the snippet keeps it in a variable.